**I wrote "24-hour retention" next to Claude strict tool use in my design doc. Does that number cover everything in the request?**

No, the 24-hour figure applies to tool schemas alone. Strict tool use (`strict: true` on a tool definition in the Claude API) follows two separate rules. Tool schemas are temporarily cached for up to 24 hours since last use. Prompts and responses are not retained beyond the API response. The second rule has exceptions worth adding to your doc: prompts and responses may be retained when the model's own data retention requirements apply, or where retention is needed to comply with law or combat misuse. Two lines in the doc, one for schemas and one for message content, describe the behavior accurately.